A hobbyist's PHP astronomy-club site is getting a "what's up tonight" blurb from Claude. His first draft lists bare values in a row inside the method call, and he keeps losing track of what each position means.

The Anthropic PHP SDK is designed for PHP's named parameters, where each value is preceded by its parameter name and a colon. Optional arguments are specified this way, and the rule is firm: a parameter that has a default value must be set by name. A minimal request creates a client and names each argument:

```php
$client = new Client();

$message = $client->messages->create(
    maxTokens: 1024,
    messages: [['role' => 'user', 'content' => 'Hello, Claude']],
    model: Model::CLAUDE_OPUS_5_6,
);
```

Here `maxTokens` is 1024, `messages` holds one user turn as an array with `role` and `content` keys, and `model` selects Claude Opus 5.6 through the `Anthropic\Messages\Model` class.